**Jetpost: A Shared Inbox for People and AI Agents**

Jetpost is a plugin listed in the Claude marketplace on claude.com. Its listing calls it "a shared inbox for you, your team, and your AI." The plugin is presented as a way to pass notes between agents, send emails from a chat, collaborate in docs, hand off work, and share memory and context.

Much of that description concerns people who use more than one AI tool. According to the listing, Jetpost keeps memory and context in sync across Claude, ChatGPT, Grok, OpenClaw, Hermes, Muse, Devin, Gemini and Cursor. Those nine are named, and the listing extends the claim to the other AI tools that a person uses.

Two features support work that moves between tools. The first is shared AI memory, which means that decisions, plans and research live in one place that any AI assistant can read. The listing says that this stops users from re-explaining their project in every new chat. A search feature goes with it and finds past notes, decisions and conversations across a user's workspace.

The second is the handoff. A user starts a task in Claude and then passes it to a teammate or to another AI tool. The listing's claim is that nothing gets lost in the transfer, and the reason it gives is that every note carries the full context.